# A duplicate filter that rejects first-time uploads

A regional library network refuses any document its screening service has seen in the past minute, meaning to catch accidental double uploads to Claude. Librarians report refusals for documents they attached only once.

The filter assumes one request per file, which Inference hooks (Claude Enterprise only) don't promise. With file checks (beta), a single file can reach the AI security server in separate file frames, each with its own `request_id` and its own verdict. A document attached in a chat or a project can produce two frames, and nothing links them. Uploading the same file again creates a new frame too, so the filter can't tell these cases apart.

The fix is to drop the recent-files memory and base each verdict only on what the frame holds, such as `sensitivity_labels` or `content`. The same file then gets the same answer every time.